**Q: Our Linked billing app isn't published yet and my test customer can't link it. What did I miss, and what's the right order of work?**

Most likely the person approving isn't a test user yet. In Claude Platform OAuth (beta), an OAuth app that hasn't gone live can be linked only by its test users. Add the approver from your test customer as a test user before you attempt the link.

For Linked billing, where customers pay for Claude usage in your product through their own Claude organization, work through these stages:

1. Set up your OAuth app.
2. Link and bill a test customer, with their approver added as a test user first.
3. Test the app and publish it.